Claude Code's `managed-settings.json` is where administrators of third-party (3P) Claude Desktop deployments undo a change from v5.11492.5 (2026-11-13). That release made most shell commands in Claude Code's sandbox ask first, and the sandbox is the default on managed macOS and Linux. The fix is `"autoAllowBashIfSandboxed": true` in the file's `sandbox` block. For SSH sessions, edit the file on the host. When the file is new, it also needs `"parentSettingsBehavior": "merge"` at the top level:

```json
{
  "parentSettingsBehavior": "merge",
  "sandbox": {
    "autoAllowBashIfSandboxed": true
  }
}
```